`organization_id` on List Connector Request Blocks, in the beta Connectors API for Claude Enterprise organizations, is restricted for most keys. Unless the key is a `read:compliance_org_data` or `read:org_audit` key created for all of a parent organization's linked organizations, it may pass only its own organization's ID, and naming another organization returns 404. For a key with no organization of its own, the parameter is required on every request.